The Yardi Deal Manager plugin for Claude lists 14 tools on its marketplace page, and every tool name begins with the prefix `dm_`. They cover six areas: deals, object details, pending tasks, proposals, reports and tenants. Examples of the naming include `dm_deals_get_active_deals`, `dm_pendingtask_get_pending_tasks` and `dm_tenant_get_tenants`.